**`authorization_check_unavailable`** is one of six Claude Admin API error codes meaning that a Create Workspace request with a customer-owned Amazon S3 bucket attached (Enterprise Frontier Safeguards, in beta) created no workspace. For this code, wait the number of seconds in the `Retry-After` header, then send the request again. The other five are `approval_required`, `baa_confirmation_required`, `human_review_on_with_external_storage`, `transcripts_storage_required`, and `grant_required`.